**Can someone walk me through one iteration of this code?** *It's Anthropic's simplified Python `sampling_loop` for computer use, and I'm reviewing it.*

```python
response = client.messages.create(
    model=model,
    max_tokens=4096,
    messages=messages,
    tools=TOOLS,
)
messages.append({"role": "assistant", "content": response.content})
tool_results = process_tool_calls(response)
if not tool_results:
    return messages
messages.append({"role": "user", "content": tool_results})
```

The pass opens with a Messages API call through `client`, an `anthropic.Anthropic()` instance; `TOOLS` declares only `computer_toolset_20260801`. Claude's `response.content` joins the history as an `assistant` message. Next, `process_tool_calls`, your application's helper, runs Claude's actions in order and collects the results. An empty collection means no computer use calls were answered, so `return messages` ends the loop. Otherwise all results go back together in a single `user` message, and the next pass begins.